Risk and stress-test analytics run only on a saved portfolio, so an advisor's permission has to come first. The question is put once in a conversation, in plain terms, ahead of any save, and declining it does not end the review, which simply proceeds without those analytics. A connected platform is also required, and the close of the chat lists each portfolio actually saved. This is how portfolio-rebalance-review, a skill in Anthropic's Claude for Financial Advisors, gates its analytics pass.